After a long chat, a veterinary pathologist finally has a literature roundup from Claude that matches his interests. He has been saving his prompts and corrections in a text file to paste in next week. A skill replaces that file: it saves the work done once with Claude so the report can be triggered at any time. The Claude Academy course AI Fluency for Scientists (beta) suggests asking in the same chat:

```
I would love to get a report like this every week. Set up a skill so that when I say "give me my weekly news report," you do all of this again, with my feedback built in.
```

From then on, that phrase repeats the work with his corrections included. If Claude can't save skills for him, he should ask it for a step-by-step guide.